A game writer built a script that generates tavern dialogue, with a home-made "randomness dial" that he turns up for wilder lines. Under the hood the dial sets `temperature`, and sometimes `top_p` or `top_k`. Since he pointed the script at `claude-sonnet-5-5`, turning the dial makes the request fail.

Claude Sonnet 5.5 rejects non-default values for `temperature`, `top_p` and `top_k` in the Messages API. It refuses them the same way that it refuses the legacy extended thinking form `thinking={"type": "enabled", "budget_tokens": N}`, which returns a 400 error. The restriction applies with or without thinking, Claude's reasoning step before the answer.

His Python SDK call should stop sending custom values for those three parameters:

```python
import anthropic

client = anthropic.Anthropic()
response = client.messages.create(
    model="claude-sonnet-5-5",
    max_tokens=16000,
    thinking={"type": "adaptive"},
    messages=[{"role": "user", "content": "Write a grumpy innkeeper's greeting."}],
)
```